An IT team's dashboard refreshes a security overview of many linked organizations through the Security posture endpoint of Anthropic's Compliance API. It gets 429 responses while total traffic is far below 600 requests per minute, and its immediate retries seem to leave less room for the team's other jobs.

Both symptoms have an explanation. The Compliance API has a shared limit of 600 requests per minute for each parent organization, and Security posture has a lower limit of its own, also keyed to the parent organization. A request that the shared limit lets through counts against the endpoint's limit too. When the endpoint's limit then refuses it, one request of the shared limit has already been used.

The dashboard should pace its Security posture calls separately from other Compliance API traffic, and on a 429 wait the seconds given in `retry-after` before retrying.